**The SPIFFE ID links SPIRE to an Anthropic federation rule**

A SPIFFE ID is a workload's identity URI, in the form `spiffe://<trust-domain>/<path>`. In SPIRE, a registration entry assigns it by mapping the workload's runtime selectors to the ID. Each workload calling the Claude API through SPIRE-based Workload Identity Federation needs such an entry. The same ID is then used on Anthropic's side, in the federation rule's `subject_prefix`. For a workload that is already registered, note its existing ID; for one that is not, register it first.